A longer review and a required **Verified** label are what a developer should expect when a Claude connector listing sends users to more than one server address. Until the listing carries that label, it can't be published. Nothing stops a new submission from being set up this way from the start, whether it lists several labeled URLs (**Multiple URLs**) or matches customer-entered URLs against a regular expression (**URL pattern**). These conditions apply to any option under the portal's **Users connect to different URLs** heading.